A podcast studio runs a show-notes worker on a Compute Engine VM that was launched with the default settings. The developer wants the VM to reach the Claude API on the strength of its Google identity, and she wants to know what to arrange before starting.

Workload Identity Federation (WIF) does this by exchanging a Google-signed identity token for a short-lived Claude API access token. Two prerequisites affect her plan. The workload needs a user-managed Google service account attached to it, and the Compute Engine default service account does not meet that requirement. She should attach a dedicated account such as `inference-worker@my-project.iam.gserviceaccount.com`.

The second prerequisite is on the Anthropic side. Whoever performs the setup needs permission to create service accounts, federation issuers and federation rules in the Claude Console for the studio's Anthropic organization. If her login lacks that permission, she has to obtain it or hand the step to someone who holds it.